**Q: The Claude Code installer seems broken on Windows. On my desktop I got `The token '&&' is not a valid statement separator`, and on my laptop `'irm' is not recognized as an internal or external command`.**

The installer isn't broken. Each error means the command was meant for the other shell.

Your desktop message about `&&` means you are in PowerShell, so use the PowerShell command:

```powershell
irm https://claude.ai/install.ps1 | iex
```

The laptop message about `irm` means you are in CMD, so use the CMD command:

```batch
curl -fsSL https://claude.ai/install.cmd -o install.cmd && install.cmd && del install.cmd
```

To avoid the mix-up when installing Claude Code, read the prompt first: PowerShell shows `PS C:\`, and CMD shows `C:\` without the `PS`.